A sixth-grade teacher doesn't have her curriculum file handy and simply types the unit and lesson number, asking for three levels of it.

Anthropic's `k12-lesson-differentiation` skill can look the lesson up in the Learning Commons Knowledge Graph, but only when both conditions hold: Illustrative Mathematics (IM) is confirmed as the curriculum, and the teacher named the lesson (Scenario B3) rather than uploading or linking it. Claude then calls `find_curriculum_lessons` with `author="Illustrative Mathematics"`, in one of two modes.

For a lesson named by position, such as "Grade 6, Unit 2, Lesson 3", it uses `ordinalName="Grade N, Unit N, Lesson N"` after expanding abbreviations. For a lesson named by title, it uses `lessonName="<content words from the title>"` with no grade, unit or lesson numbers. Uploaded or linked lessons skip this step because their content is already available.